**Organization name and channel in a federated agent access report**

The organization name and the channel are two of the items that belong in a report to your Anthropic account team about Claude Tag federated agent access, the feature that connects a gateway, AWS role, Google Cloud identity, or authorization server. The channel to name is the one where the problem happened. Such a report is the step to take when no troubleshooting entry resolves the issue, and it also carries the time of the failing request and Claude's error text, but never a token.